**Which version value goes with the effective settings request**

The date-shaped string `2026-10-21` is the version value in the example request for Get effective organization settings, part of Anthropic's Compliance API. That operation, a GET to `/v1/compliance/organizations/{organization_id}/settings`, reports an organization's settings after all policies are applied. With curl, the value travels in the header called `anthropic-version`, added through this option:

```bash
-H 'anthropic-version: 2026-10-21'
```